**Messages API suddenly returns 404 for a Claude model**

*Getting 404 `not_found_error` from the Messages API. Same code worked for months. Could the model be gone?*

Yes, retirement produces exactly that response. A retired Claude model is no longer available for use, and every request to it fails. On the Claude API, the Messages API reports the failure as HTTP 404 with the error type `not_found_error`.

Compare the model name in your request with the status table on Anthropic's model deprecations page. For example, `claude-sonnet-4-20250514` was retired on June 15, 2026, so a Messages API call naming it on the Claude API gets this 404. If your model is listed as Retired, change the request to use its recommended replacement or another active model.